**What state should survive a dropped stream?**

*After my Claude Managed Agents stream reconnects, I keep my in-memory tables of tool calls and carry on. Should a Python client trust them?*

Anthropic's reference tool loop (beta sessions API, Python 3.11+, `anthropic` 2.19.0+) doesn't. On each connect or reconnect it first retrieves the session and exits if the status is `"terminated"`. Otherwise it empties its seen event IDs, tracked calls and call states, then replays the whole event history. Nothing then depends on what an earlier stream delivered.

```python
async with await sessions.events.stream(session.id) as stream:
    if (await sessions.retrieve(session.id)).status == "terminated":
        break
    seen.clear()
    calls.clear()
    states.clear()
    done = False
    async for event in sessions.events.list(session.id):
        track(event)
```

This block sits inside a `while True` reconnect loop. `sessions` is `AsyncAnthropic(max_retries=10).beta.sessions`, and `track` updates the three collections from one event.